A veterinary clinic's appointment agent on Claude Managed Agents reaches its booking system through an MCP (Model Context Protocol) server. The developer has stored the OAuth tokens but is unsure how the platform should identify the app when it asks for fresh ones.

That choice lives in `token_endpoint_auth`, a field inside the `refresh` block of an `mcp_oauth` credential in a vault, the Managed Agents credential store. Its `type` takes one of three values:

- `"none"` is for a public OAuth client and is the only value without a `client_secret`.
- `"client_secret_basic"` is for a confidential client that sends its secret through HTTP Basic auth.
- `"client_secret_post"` is for a confidential client that sends its secret in the request body.

The clinic's app is a public client with no secret, so the developer writes:

```json
"token_endpoint_auth": { "type": "none" }
```